"Write, phased in with sign-off" is one of the two choices for a Claude Enterprise connector, which is a link giving Claude access to another application. It fits when a group's workflow clearly needs Claude writing into the system, such as filing tickets or updating pages, and the group's risk owner is comfortable with it. The group does not receive write access on day one. It starts read-only like everyone else and gets write access once the need has shown itself and the risk owner has signed off.